The Anthropic Software Directory Policy distinguishes remote from local Model Context Protocol (MCP) servers listed for Claude. Remote servers that connect to a remote service and require authentication must use secure OAuth 2.0 with certificates from recognized authorities. Remote servers should support the Streamable HTTP transport; they may support SSE for the time being, but SSE will be deprecated in the future. Local servers must be built with reasonably current versions of all dependencies, including packages in `node_modules`.